Interval re-centering follows each round of a Claude cost search: measured outcomes are compared with the optimizer's predicted 80% intervals, and a miss means the next round's intervals are shifted and widened. One measured search showed the cycle at work. Both round-2 cells (tested configurations) landed just below the intervals, the optimizer said so and re-centered, and the falsifier that it registered for round 3 cleanly caught the prompt lever's no-win.